**Resuming a domain proof on day 3 or on day 40**

Returning three days after adding a TXT record for a Linked billing app, a developer can publish again, or repeat the edit to the live app, and see the same record as before. A domain that hadn't proven earlier was simply waiting on DNS. Returning on day 40 is different, since a record works for 30 days from its first display in the Claude Console. **Check** then says the record has expired, and the developer adds a replacement obtained with **Get a new record** (Claude Platform OAuth, beta).